# Questions developers ask about the `config.py` prompt in the Claude support chatbot example

These answers concern Anthropic's Python example of a Claude API support chatbot for the fictional Acme Insurance, which runs on Claude Opus 5.6 (`claude-opus-5-6`).

**Where does product knowledge live?**
It lives in Python string constants, one per subject. `STATIC_CAR_INSURANCE` holds car coverage and `STATIC_ELECTRIC_CAR_INSURANCE` holds electric vehicle coverage. Each constant encloses its text in `<static_context>...</static_context>` XML tags.

**How many sample conversations are needed?**
The minimum is 4–5 "good" interactions, written once the static content exists. They guide Claude's responses, and Acme keeps them in a string named `EXAMPLES`.

**Are facts and samples enough?**
No. The prompt should also state the important dos and don'ts for dealing with customers. Brand guardrails or support policies are possible sources for these rules. Acme stores its rules in `ADDITIONAL_GUARDRAILS`.

**How do the pieces become one prompt?**
A single join combines them, with static content first, samples second and guardrails last:

```python
TASK_SPECIFIC_INSTRUCTIONS = " ".join(
    [
        STATIC_GREETINGS_AND_GENERAL,
        STATIC_CAR_INSURANCE,
        STATIC_ELECTRIC_CAR_INSURANCE,
        EXAMPLES,
        ADDITIONAL_GUARDRAILS,
    ]
)
```

**Why is the chatbot's persona missing from that list?**
The persona, an assistant named Eva, is defined in `IDENTITY`, which is the system prompt and stays separate from `TASK_SPECIFIC_INSTRUCTIONS`. Anthropic recommends writing the bulk of prompt content in the first `User` turn, with role prompting as the only exception.